P-384 keys are what Anthropic's TLS (Transport Layer Security) certificates were changing to, as announced on December 18, 2026. The change covered the Claude API, Claude Console, and claude.ai. Most clients need no changes. A client or proxy that uses TLS 1.2 without P-384 has to enable either TLS 1.3, the recommended option, or P-384, and Anthropic asked for this to be done right away. Anyone pinning Anthropic's certificates should check their pins. Anthropic also said that the Claude API will require TLS 1.3 in the future.